The `path` argument of Claude Code's `EnterWorktree` tool names an existing git worktree for the session to switch into. On first entry, that target may be a worktree of the current repository. If the repository contains other repositories, the target may also be a worktree of one of those nested repositories. One exception applies on Claude Code v2.1.352 or later: a self-hosted environment can refuse a nested repository.